**Same token count, a different price list**

A developer has measured the tokens that an eval will consume, and the Claude app under test calls the model through Vertex. Multiplying those tokens by first-party Claude API prices would be a mistake, since those prices cover first-party use alone. The same caution applies to Bedrock and to other providers. What the calculation needs is the per-token pricing of whichever provider the app uses, found on that provider's rate card.